**`javascript_exec` takes an expression, not a `return`**

`javascript_exec` belongs to the browser use tool (`browser_toolset_20260801`) on the Claude API, and it is switched off until a request enables it in `configs`. Its `text` input holds JavaScript written by Claude, which your executor (the code in your application that drives the browser) runs in the context of the page. Whatever the last expression evaluates to goes back to Claude as text. The input is written as an expression, so the executor should not expect a `return` statement. Page scripts carry the page's privileges, so enable this member only in sessions without credentials.